**Q: I've been poking at an older integration of ours that uses MCP tunnels in the Claude API. My understanding is that listing a tunnel's certificates hits the same URL as creating one, only with GET. Have I got that right?**

Yes. List Tunnel Certificates, one of the Claude API's beta organization Tunnel Certificates endpoints, is:

```
GET /v1/organizations/tunnels/{tunnel_id}/certificates
```

Create Tunnel Certificate uses that identical path with POST, so the method is the only difference between the two request lines. The one placeholder in the path is `{tunnel_id}`, which identifies the tunnel whose certificates you want. Since you are reviewing existing code, note that List Tunnel Certificates is marked deprecated, and Create Tunnel Certificate carries the same label.